**Remote Control turned off after a VS Code sign-out**

Open Claude Code chats in VS Code lost Remote Control when the user signed out, starting with the December 15, 2026 release, version 2.1.348. Turning it off was made part of the sign-out itself. Getting it back involved two steps in order: sign in first, and then run the command that re-enables it, which is `/remote-control`.